Customer-managed encryption keys apply to local session transcripts in the Claude Enterprise Compliance API: the transcripts are encrypted under your key and returned normally. While the key cannot be used, for example because you disabled or revoked it or because it is unreachable, the messages endpoint answers 503 Service Unavailable for the affected pages instead of returning content. Such messages are never reported as `not_captured`. Listing sessions and retrieving session metadata continue to work.